`permissions.disableBypassPermissionsMode`, `allowManagedHooksOnly`, and `sandbox.enabled` are examples of Claude Code switches that only restrict. When a developer is signed in to an organization managed in the Enterprise Admin Console and the computer also has managed settings, the two sets may give such a switch different values. Claude Code then applies the stricter value, whether it came from the computer or from the console.